**Fields to parse after denying a Connector Request**

Code that reads the result of a connector denial finds these top-level fields in the example 200 response: `blocked`, `connector_id`, `created_at`, `directory_connector`, `latest_requested_at`, `resolution_id`, `resolved_at`, `resolved_by`, `status` and `type`. The nested `directory_connector` holds `id`, `description`, `directory_url`, `name`, `type` and `url`. The top-level `type` is `connector_request`. This object comes from Deny Connector Request, `POST /v1/organizations/connector_requests/{directory_connector_id}/deny`, in the Claude API's beta Connectors API. Claude Enterprise organizations can call it, while Claude Platform (Claude Console) organizations and organizations with HIPAA readiness enabled cannot.